**Q: A memory has several versions. How do I tell which one is current?**

Check `memory_version_id` on the memory itself. Items returned by the `anthropic_beta_memories` data source in the Anthropic Terraform provider include this attribute, which is the ID of the memory version holding the memory's current content. These IDs have the form `memver_...`.

Memory versions have no flag that marks the latest one, so there is nothing on a version to read for this. Compare each version's ID with the memory's `memory_version_id` instead. The version whose ID matches is the one that holds the current content.